**Reviewer's Guide: Reading a Claude Support Bot's Self-Test Output**

A self-test is a prompt line that has Claude quiz itself on a knowledge base supplied in the prompt. Anthropic's IT support example ends with a format rule and that line:

```text
When helping users, always check the knowledge base first. Respond in this format:

<response>
  <kb_entry>Knowledge base entry used</kb_entry>
  <answer>Your response</answer>
</response> Write some test questions for yourself and answer them using the knowledge base, just to make sure you understand how to use the knowledge base properly.
```

Use Claude's reply in that example as a reference when you read your own bot's output.

**Coverage.** The knowledge base had two entries, one on resetting an Active Directory password and one on connecting to the VPN. Claude simulated two user questions, about a forgotten email password and about reaching internal resources from home, and answered one from each entry.

**Shape.** Each answer sat in a `<response>` block with both child tags. The template adds format specification on top of retrieval grounding, so the origin of an answer and its layout are both held steady.

**Citation.** Every entry carried an `<id>` and a `<title>` next to its `<content>`. Claude cited them in "ID: title" form, as in `<kb_entry>1: Reset Active Directory password</kb_entry>`. That label tells you which entry to hold the answer against.

**Fidelity.** Compare specifics, since the sentences may differ. Claude expanded the terse steps into friendlier numbered lists, and the VPN entry went from three steps to four. The values password.ourcompany.com, GlobalProtect and "vpn.ourcompany.com" were preserved. The password answer also added that the username is the "same as your email address", which the entry did not say.